**Reaching the latest reply without a mouse**

Elena is a blind software engineer who uses a screen reader in VS Code. To hear Claude's newest answer she tabs through a long conversation, and when she approves an action permanently she wants a keyboard way to choose where that approval is stored.

Claude Code 2.1.268 (September 10, 2026) added two features to the VS Code extension for keyboard and screen reader users.

The first is the "Claude Code: Focus last message" command, which moves keyboard focus to the newest message in the conversation. Elena runs it instead of tabbing through earlier messages.

The second concerns always-allow permission rules, which let an action proceed without asking again. The Left and Right arrow keys change where such a rule is saved. Both additions were listed for the VS Code extension.